**Q: Which Anthropic Terraform provider settings can't be used with Claude Managed Agents on Amazon Bedrock? I wanted to override the URL and pass a key.**

Neither is possible there. Five provider arguments are unavailable when `platform = "bedrock"`:

* `organization_id`
* `profile`
* `api_key`
* `auth_token`
* `base_url`

That rules out the URL override (`base_url`) and the key (`api_key` or `auth_token`). On this platform the provider signs requests with AWS credentials, taken from the default AWS credential provider chain or from the profile in `aws_profile`. Take care not to confuse the two similar names: `aws_profile` works on Bedrock, while `profile` doesn't. The block you need sets `platform`, `aws_region` and `aws_account_id`, plus an optional `workspace_id` for the Amazon Bedrock project.